A strategy consultant has a client meeting coming up and needs an estimate of how big a market is, with every assumption traceable. A friend in private equity has a different chore: wiring the other side's projections into his own spreadsheet.

Anthropic's case study on Crunched, an AI Excel analyst built on Claude, covers both jobs. Crunched fills out templates, links into input sheets, and builds valuation models, business cases and analyses from scratch. It can link a counterpart's "management scenario" into an associate's own LBO (leveraged buyout) model. It can also build a fully linked market model, for example sizing the total addressable market for online beauty products in Florida, with granular assumptions, verifiable rationales and clickable links. One management consulting firm used Crunched to build such market sizing models in hours instead of days.